**Q: I only remember part of a word from a Slack message, and a couple of words from another one exactly. What text tricks does Slack search give me?**

Three text matching forms appear in the slack-search skill of the partner-built Slack plugin in anthropics/knowledge-work-plugins:

```
"exact phrase"
-word
wild*
```

Quotation marks match an exact phrase, which suits the words you remember precisely. A minus sign in front of a word excludes messages containing that word. An asterisk performs wildcard matching, which helps with the partly remembered word, but it comes with a condition: at least 3 characters must come before the `*`. A two-character prefix falls short of that minimum.